The aia-generation skill, in the ai-governance-legal plugin of anthropics/claude-for-legal, puts a gate before certification of an AI impact assessment (AIA). Ahead of sign-off, which marks Status: APPROVED, Claude is told to read `## Who's using this` in the plugin's CLAUDE.md. If the role is Non-lawyer, Claude is to ask whether an attorney has reviewed the assessment, because a certified AIA becomes the record the company relies on if a regulator or affected party asks how the use case was assessed. Passing the gate takes an explicit yes. DRAFT assessments for attorney review do not require it.